**Claude Code told me to type a command myself. Why?**

*My Ruby app hit a 401 from the Claude API, and Claude Code asked me to enter `! ant models list` instead of just running it. It runs everything else for me!*

That request is correct. Through at least version 2.22.0, the `anthropic` gem never renews an `ant auth login` sign-in, and `ant models list` is the command that does. The renewal produces a new token that has to be saved. With the Bash sandbox on, a run made by Claude Code itself can't save that token, and you may then have to sign in again.

Type this at the Claude Code prompt:

```
! ant models list
```

If it fails, sign in again with `! ant auth login`, typed the same way.